**Q: If I use the review-reputation skill in Anthropic's Small Business plugin, will Claude just post replies to my reviews on its own?**

No. The skill's response-patterns reference, in the GitHub repository anthropics/knowledge-work-plugins, has every review response drafted for approval. A reply is posted only after you, the owner, have read it. The stated reason is short: "A public response cannot be taken back." Claude's job is to write the draft and show it to you, and the posting waits on your reading it. The rule covers every review response, so it applies to a thank-you under a glowing review just as much as to an answer to an angry one.